**Outcomes of a failed prefix check**

The prefix check, which tests whether the content ahead of returned thinking blocks is unchanged on Claude models with preserved thinking, has no single failure outcome. A 400 error may or may not follow, and the model decides. With `prefix_mismatch_behavior` unset, Claude Opus 5.6 returns a 400 error, whereas Claude Opus 5.5 is marked as a possible 400 error and can accept the request. Message Batches API items that leave the setting unset get no error. Defensive code covers both the rejected request and the one that passes without an error.